The eligibility mark on a customer's user profile in Claude Platform covers two programs at once: Enterprise Frontier Safeguards (EFS) and zero data retention (ZDR). Because the mark is shared, a platform that is ending EFS for a customer but will serve them with ZDR leaves the mark in place. Its only action is to move the customer's traffic off EFS.